Fast mode is a Claude Platform option that delivers up to 2.5x higher output tokens per second than standard speed on the Claude models that support it. It is billed at premium pricing. The feature does not swap in a different model: a request in fast mode runs on the same model, served with a faster inference configuration. Intelligence and capabilities therefore stay as they are at standard speed, and the things that change are the rate of output and the price.